Arm 2 of the three-arm protocol for Claude API preserved-thinking migrations runs the unchanged harness (the request-building code) with `drop_block` set. On models with preserved thinking, such as Claude Fable 5.2, `drop_block` causes the API to drop `thinking` blocks invalidated by history edits rather than fail the request. For every response, the run records `input_transformations`, whose entries identify the dropped blocks. Those records are then joined to each conversation's eval score and token usage.